A training lead at a logistics company wants staff to stop forwarding Claude's analyses unchecked. He proposes building deliberate pauses into their workflow, and his director asks whether any evidence supports that.

He can point to Anthropic's discernment-nudge skill, which detects complex tasks and prompts Claude to offer nudges for further validation. The Anthropic Education Report "How people check Claude's work," dated 2026-09-10, reported that Anthropic had tested the skill with a few enterprises. The results suggested that inserting pauses into a workflow increases discernment, meaning the checking of AI output for accuracy and relevance.

He should present this carefully. The report called the evidence directional, so it indicates a likely effect and does not prove one. The authors said they planned intervention studies to measure the skill's impact on organizations. To try it himself, he can ask Claude to install discernment-nudge.